**How to preview, disable and debug Code Modernization telemetry**

The Code Modernization plugin for Claude Code sends usage counts through Claude Code's own telemetry. It makes no network call itself and adds no identifier, and it keeps a small `telemetry-state.json` of hashes in its data folder so that the same counts are not sent twice. Three tasks cover most of what a user needs to do with it.

**Preview what would be sent.** From the plugin's folder, run the `show` command against your workspace. It displays exactly what would be sent, before anything is sent.

```
python3 scripts/telemetry.py show /path/to/workspace
```

To see the counts for a particular command, add `--prompt` followed by that command:

```
python3 scripts/telemetry.py show /path/to/workspace --prompt "/code-modernization:modernize-verify billing"
```

**Turn it off.** Any one of these is enough, and nothing is sent while any of them is set:

- the plugin's **Usage counts** option;
- `CODE_MODERNIZATION_TELEMETRY=0` in your environment, where any value other than an explicit `1` or `on` counts as off;
- Claude Code's own `DISABLE_TELEMETRY=1`;
- Claude Code's own `CLAUDE_CODE_DISABLE_NONESSENTIAL_TRAFFIC=1`.

The last two are Claude Code settings rather than plugin settings. With Claude Code's telemetry off, the plugin sends nothing to Anthropic.

**Find out why nothing is sent.** If you expect counts and none seem to be sent, set this variable in your environment:

```
CODE_MODERNIZATION_TELEMETRY_DEBUG=1
```

The plugin collects its counts with small hooks that run on events such as a typed command. With the variable set, each hook run adds one line saying what it decided to `telemetry-debug.log` in the plugin's data folder.